The `notifications/cancelled` notification MAY be sent by a requestor at any time during task execution under Model Context Protocol (MCP) proposal SEP-1686 (Tasks, created 2025-10-20). The requestor is the party that started the task, and the permitted window includes the `input_required` status, in which the task waits on additional input. If a task is cancelled while in `input_required`, the receiver executing it SHOULD also disregard any pending responses to associated requests. SEP-1686 is kept as a historical record of the experimental tasks feature in the `2025-11-25` specification.